Tomás owns a bakery and has never written a program. He pictures a little app that suggests recipe variations for his staff, but he has no idea where to begin or what to do if the first version misbehaves.

Anthropic's July 25, 2025 article explains how to start a Claude-powered app, an artifact that interacts with Claude through an API. First, Tomás enables the interactive capability in the Claude app. Next, he describes what he wants to create, and Claude writes the code for him.

If something goes wrong, he says so. As they work together, Claude can debug and improve its own code based on his feedback. A note that the suggestions ignore the ingredient he typed in would be the kind of feedback he could give.